**Q: The Owner has added our CA to the Claude Enterprise MCP tunnel and the fingerprints match. Is it live instantly, or is there a delay before I roll out the server cert?**

Give it 1 minute. A certificate authority (CA) that was newly added to an MCP tunnel can take time to apply, and requests fail unless the CA behind the deployed server certificate is active on the tunnel. The wait is the last step of adding a CA: print the fingerprint of `ca.crt`, have an Owner add the file, compare the fingerprints, then wait 1 minute. After that, carry on with your task and deploy the certificate that the CA issued.